**I'm writing an allowlist of env vars for the Claude Code process our self-hosted wrapper launches. Which address variables have to survive?**

Three address variables belong on that list in Claude Code self-hosted environments (public beta, Team and Enterprise plans), whenever your wrapper script rebuilds the environment of the child, the Claude Code process it starts:

- `SESSION_INGRESS_URL` and `CLAUDE_RUNNER_API_BASE_URL` hold the Anthropic API address for session-scoped calls. Carry both over. Wrappers receive `CLAUDE_RUNNER_API_BASE_URL` from runners on v2.1.339 or later.
- `CLAUDE_CODE_RUNNER_FORWARDER_ORIGIN`, when set, is the address of the runner's proxy-authorization listener. It requires v2.1.339 or later on the runner and the child, and it can be unset.

These aren't the only variables the child needs. If you launch it by any means other than `exec`, forward the full environment.